A family-history website holds a large backlog of transcribed letters and uses the Claude API to tag each one with names, places and dates. The tags appear in search whenever they are ready, and no visitor sits watching a spinner. Still, the developer has been trying to shave seconds off each call and types `/claude-api latency-optimize`.

That workflow is meant for shortening a wait, and this traffic has nobody waiting on it. For such a workload it says so directly and points to two better fits: Batch Processing, and the `/claude-api cost-optimize` subcommand.

The test is whether a person waits on the response. If the same site later adds a chat where visitors ask questions about an ancestor's letters, that feature would have someone waiting, and latency work would apply to it.